Two departments are merging at a software company, and the people operations lead must reshape the groups in the company's spending system: one new group, some moved colleagues, and some old groups and a departing employee retired. The system is Pliant, a corporate card and spend management platform, and the Pliant connector for Claude lists tools, or named operations, for teams and members. They include:

```
create_team
add_team_members
assign_project_team
demote_team_managers
deactivate_member
deactivate_team
delete_teams
```

Deactivating and deleting appear as separate tools for teams, `deactivate_team` and `delete_teams`, while the one named for retiring a member is `deactivate_member`. According to the Pliant listing in the Claude marketplace, changes require the user's approval, and the work stays within the user's existing Pliant permissions.